**Q: I already use `ANTHROPIC_FOUNDRY_BASE_URL` with Claude Code. Can I reuse that value for Claude Desktop on 3P, and is plain `http` allowed?**

You can reuse it. `inferenceFoundryBaseUrl`, the Claude Desktop on 3P key that points Microsoft Foundry traffic at a gateway or proxy you operate, takes the same value as Claude Code's `ANTHROPIC_FOUNDRY_BASE_URL`, so one value serves both settings.

The value must use `https`, with a single exception. When it comes from an MDM profile or the local configuration file, it may use `http` for a proxy that listens on the device's own loopback address. A bootstrap server response cannot deliver a loopback value, so a proxy on the loopback address has to be set through the MDM profile or the local file.